Companies commonly put too little into making their verification loop work well, and that mistake matters when an agent receives a task, perhaps fans out and splits it into parts, and proceeds at length with no human involved. In that kind of closed-loop development, nothing ranks above verification. This view was stated in an Office Hours interview with Niklas Gustavsson of Spotify, and it belongs to Boris Cherny, the Anthropic engineer who created Claude Code.